# Tool Reference: Mend AppSec MCP

**What it is.** Mend AppSec MCP appears in the Claude marketplace as a way to bring Mend.io's application security (AppSec) intelligence into Claude. Developers use it for help securing software as they build, and security teams use it for help understanding and acting on risk throughout the organization.

**How security teams reach their data.** The listing says that security teams get a direct way to query Mend.io platform data through Claude. They do not have to dig through dashboards or put together manual reports to do so.

**Tools.** The marketplace listing names fourteen tools. Five of them have names beginning with `mend-custom-sast-protocol-`, where SAST stands for static application security testing:

| Tool name | Suffix |
|---|---|
| `mend-custom-sast-protocol-guide` | guide |
| `mend-custom-sast-protocol-validate` | validate |
| `mend-custom-sast-protocol-upload` | upload |
| `mend-custom-sast-protocol-download` | download |
| `mend-custom-sast-protocol-approve` | approve |

Nine more tools complete the set:

- `mend-code-security-assistant`
- `mend-dependencies-assistant`
- `mend-findings`
- `mend-get-finding-details`
- `mend-get-mcp-rules`
- `mend-get-projects-tree`
- `search_docs`
- `mend-cli`
- `mend-suppress`

**Naming patterns.** Thirteen of the fourteen names start with `mend-` and separate their words with hyphens. The exception is `search_docs`, which carries no `mend-` prefix and uses an underscore. Three names begin with `mend-get-`, namely `mend-get-finding-details`, `mend-get-mcp-rules` and `mend-get-projects-tree`, and two names end in `-assistant`.